Before running an automated pull request review with `/code-review`, a developer needs the GitHub command-line tool, `gh`, both installed and authenticated, and must be working in a Git repository that has GitHub integration. Guideline checking works from CLAUDE.md files, which are recommended for that purpose but not mandatory. These are the requirements that Anthropic's Code Review Plugin lists in its README.